What is the least you must supply to get going? Only a bucket of your own. An organization on Claude Models on Google Cloud (Anthropic managed) can leave out a customer-managed encryption key, in which case an Anthropic-managed key serves the workspace. Leaving out the bucket isn't possible. This split, with storage required and your own key optional, applies to the cloud resources for Enterprise Frontier Safeguards, which is in beta.